**`auth.claude.com` is called over plain HTTP**

`auth.claude.com` handles approvals for Linked billing (Claude Platform OAuth, beta), and no Anthropic SDK covers it, so your back end sends HTTP requests directly. In Python, `httpx2` is at hand because it comes with the Anthropic SDK. Below, `body` holds the fields of the pushed authorization request, which starts the approval. The function raises on failure and otherwise returns the approval URL with the `state` and `code_verifier` to store.

```python
from urllib.parse import urlencode

import httpx2


def start_approval(body: dict, state: str, code_verifier: str) -> dict[str, str]:
    response = httpx2.post(
        "https://auth.claude.com/v1/oauth/par", json=body, timeout=10
    )
    if not response.is_success:
        raise RuntimeError(f"Request failed: {response.status_code} {response.text}")
    query = {"client_id": body["client_id"], "request_uri": response.json()["request_uri"]}
    return {
        "approval_url": f"https://auth.claude.com/oauth/authorize?{urlencode(query)}",
        "state": state,
        "code_verifier": code_verifier,
    }
```